**I'm defining an enum for everything my client can send into a Claude Managed Agents session. What's the full set, and is any content off limits?**

Claude Managed Agents (beta) has six user event types:

- `user.message` carries text, image, or document content.
- `user.interrupt` stops the agent while it runs.
- `user.custom_tool_result` responds to a custom tool call from the agent.
- `user.tool_confirmation` approves or denies a tool call when a permission policy requires confirmation.
- `user.define_outcome` sets an outcome for the agent to work toward.
- `user.tool_result` provides `agent_toolset` results, for sessions with `self_hosted` environments only.

One content block is forbidden in all of them. If a user event includes the placeholder `{"type": "redacted"}`, the API rejects it with a 400 error.